**Q: I assumed one policy sentence equals one rule. What happens with a sentence that has a state-specific exception?**

One sentence can compile to several rules. The Claude Cookbook guide "Content policy enforcement with Claude" passed this sentence to its Python function `compile_single_rule`: "Sign-up bonus offers greater than $1000 must be flagged for review, and in New Jersey they are blocked outright." It compiled to two rules with the same trigger, `signup_bonus_over_1000 eq true`, in `when`, but with opposite scopes:

- `custom_signup_bonus_over_1000_review` has action `flag` and is scoped to `not state eq "NJ"`.
- `custom_signup_bonus_over_1000_nj_block` has action `block` and is scoped to `state eq "NJ"`.

A New Jersey placement therefore gets the block while the flag rule is out of scope. The compiler is instructed not to collapse or drop any part of a sentence. This rule is a made-up illustration, not a real advertising requirement.